**`stop_details.resumption` after a server timeout**

`stop_details.resumption` is the object to read when a Claude Messages API response has `stop_reason: "server_timeout"`, a value returned only to requests that enable the Resumable Messages beta. Its `type` determines the next step. If `type` is `available`, resume the turn with the token in that object. Any other `type` corresponds to the case in which the response has no token, which is covered under Resumable Messages troubleshooting.